Two sisters own separate businesses, and both want Claude to reach their customer records. Marta's photography studio already has a CRM (customer relationship management) location. Lena's new bakery has none. One component of the AI CRM by MakeBox plugin, ai-crm-setup, addresses both cases. For Marta, it guides a user through connecting an existing CRM location to MakeBox MCP, on the condition that the location is compatible. For Lena, it guides a user through finding a MakeBox CRM plan. That plan is sold separately, so Lena should treat it as its own purchase apart from adding the plugin. Both sisters begin at the AI CRM by MakeBox listing in the Claude marketplace, where ai-crm-setup appears among the included items.